# Self-check: four scenarios on the Claude Enterprise Analytics API

Decide on an answer before reading each explanation.

**1. At 14:15 UTC, a request for yesterday's skill usage returns a 400 error. Is the request malformed?**
Not necessarily. Asking an engagement or adoption endpoint for a date that is not ready yields a 400 whose message names the most recent available day. Freshness differs by query, and data arrives later when an upstream pipeline runs behind, so read the error instead of trusting the clock. A gap far beyond the typical 1-day lag usually points to a pipeline failure on Anthropic's side. Contact support if it persists.

**2. Tomás sent no chat messages on Tuesday. He ran a remote Claude Code session, associated with his Claude Enterprise organization, that included git activity. Was he active?**
Yes. One condition is enough, and a local or remote Claude Code session with tool use or git activity qualifies. The other two routes are at least one chat message in Claude, and a Cowork session with tool use or message activity.

**3. Mei has used Chat and Cowork unified, which brings Cowork's features into claude.ai chat, for a month. Some of her activity still appears under chat. Is that a bug?**
No. Certain activity from these users, voice mode for example, can still be reported under chat or Cowork. Activity can also be divided between products on a user's first day with the feature and on the day it is turned off for them, with no guarantee about how it divides.

**4. A script searches connector usage for `atlassian_MCP` and finds nothing. Why?**
The connector usage endpoint normalizes names across sources. That variant, `mcp-atlassian`, and `Atlassian MCP server` are all returned as `atlassian`.